**Who holds the screenshots when Claude uses a computer?**

*New to this. If Claude is operating a desktop, does Anthropic end up with a pile of my screenshots?*

It doesn't. The computer use tool (the `computer` toolset or tool on `/v1/messages`) is client-side: screenshots and files are captured and stored in your environment, not by Anthropic.

In the Claude Messages API, the tool is eligible for HIPAA readiness and for zero data retention, both Legacy ZDR and Enterprise Frontier Safeguards ZDR (in beta, `api.anthropic.com` only). Under Legacy ZDR, a Covered Model, which otherwise requires 30-day retention, is included only if your organization qualifies. This eligibility doesn't carry over to Claude Managed Agents, where no feature is eligible for Legacy ZDR or HIPAA readiness, apart from self-hosted Managed Agents under Legacy ZDR.